**`/debug` for listing paths that `/rewind` skipped**

`/debug` turns on debug logging in Claude Code. Use it before restoring again when the `/rewind` warning `Restored the code, but skipped N files` doesn't list every skipped path. After the next restore, each skipped path can be found in the debug log:

```text
~/.claude/debug/<session-id>.txt
```

The warning's own text suggests running with `--debug` to get the paths.